A research engineer is writing a filter script and wants it to accept the same designs that an established binder-design pipeline would accept.

The thresholds reference of Anthropic's binder-gauntlet skill lists the AlphaFold2 (AF2) acceptance marks of BindCraft (Pacesa et al., Nature 2025):

- pLDDT, the model's structure confidence, > 0.8
- i_pTM, the interface confidence score, > 0.5
- normalised i_pAE, the interface predicted aligned error, < 0.35

BindCraft also filters on how far the binder's structure differs between its bound and unbound predictions, requiring a bound-vs-unbound binder RMSD < 3.5 Å.

Before she quotes the three AF2 marks in her script's documentation, the reference says to verify them against BindCraft's `default_filters.json`. It also describes i_pTM as a binary binder/non-binder predictor, so passing these marks says nothing about affinity.